Announcing Claude Code to an organization means writing messages at each step of the rollout. Rather than drafting them from scratch, a rollout lead can use templates that are already written for Slack, Teams, and email and are ready to send at every stage. These templates make up the communications toolkit, linked from Claude Academy's page on setting up and governing Claude Code.